In the advisor tool, `claude-fable-5-2` is valid on both sides of the pairing. It can be the executor, the model that asks for advice, and it can at the same time be the value of the advisor's `model`. A Claude Fable 5.2 executor has just one alternative advisor, `claude-mythos-5-2`. Claude Mythos 5.2 is offered only to organizations verified through Anthropic's verification programs, such as the Cyber Verification Program.